**Briefing: common questions about Claude in Alexa+**

*What did Anthropic announce?*
It announced that Claude models are helping power Amazon's Alexa+. Anthropic placed the work within its ongoing partnership with Amazon, which it described as aimed at bringing advanced AI technology to businesses and consumers worldwide.

*How does Alexa+ reach Claude?*
Amazon Bedrock is the access path. In Anthropic's words, "Alexa+ accesses Claude through Amazon Bedrock."

*What did Anthropic say about safety?*
The company stated that Alexa+ can draw on its capabilities in a way consistent with its commitment to trust and safety. The example it gave was advanced jailbreaking resistance, meaning resistance to attempts to make a model bypass its safeguards. The label "best in class" for these capabilities is Anthropic's own description.

*When was Alexa+ expected to be available?*
At the time of the announcement, Anthropic outlined two phases. A U.S. rollout was to begin in the next few weeks, and wider availability was to follow in the months after that. Both were forward-looking statements when Anthropic made them, so they record the plan as of the announcement rather than a completed release.